On-call Assistant, Ramp's incident agent built on Claude Code, runs on every incident that gets assigned to Ramp engineers. Austin Ray, a Staff Software Engineer, said in Anthropic's "Office Hours with Boris Cherny" interview that this covers customer support tickets requiring an engineer and also system-level incidents, adding, "We're working on it." The assistant posts a root cause analysis in the Slack channel that Ramp has for every incident, and the incident responders interact with it. Ray said Ramp had had it running since late February or March.